**Session thread event endpoints (Claude API beta)**

List Session Thread Events and Stream Session Thread Events are `GET` endpoints in the Claude API beta that read the events of one thread within a session. The listing path ends in `/events`. The streaming path places `/stream` directly after the thread ID, which differs from the session-level Stream Events endpoint, whose path ends in `/events/stream`.

```
GET /v1/sessions/{session_id}/threads/{thread_id}/events   list thread events
GET /v1/sessions/{session_id}/threads/{thread_id}/stream   stream thread events
GET /v1/sessions/{session_id}/events/stream                stream session events
```